**Worked example: comparing venues in the Claude in Chrome side panel**

Priya is on a Max plan and has three event venues open in Google Chrome tabs. She clicks the Claude icon in the toolbar to open the side panel of the Claude in Chrome extension. On her plan the panel runs as a Claude Cowork session.

She asks Claude to compare the venues and put the capacity and address of each into a note. Comparing open tabs and pulling page details into a note, doc, or form are the in-the-moment tasks that the panel suits. Claude can read the pages, click, type, navigate, and fill forms.

Priya has never changed the mode, so the panel is in "Automatically approve," its starting mode. Claude keeps working, checks each action for safety, and stops to ask when a step needs her approval. Had she picked a different mode earlier, the panel would have kept it.

When Claude opens another tab, it relies on the extension's `tabs` permission, which covers opening, closing, and switching tabs. The `tabGroups` permission lets it put that tab in a separate group with a different color, so Priya can tell it from her personal browsing.

She saves the comparison method as a skill. Skills, plugins, and connectors work here as in Cowork on desktop, and this skill can be run from any surface. Recorded workflows are not an option for her, because they belong to the classic side panel only.

The conversation is saved in her history like any Cowork session. It lives with her Claude account, not her laptop, so she reopens it later on Claude Mobile. The web or Claude Desktop would also work.